**I wrapped my marketplace validation call in try/except, expecting an HTTP error for a corrupt zip. Nothing was raised. Bug?**

No bug. The Plugins API (Claude Enterprise only) delivers content problems inside the response body instead of as HTTP errors. Even when the archive or repository can't be read at all, the request succeeds and the report says `valid: false`.

Both `validate_archive` and `validate_repository` return this same report, of type `plugin_marketplace_validation_report`. It tells you whether `marketplace.json` is well-formed, which plugins a synchronization would skip and why, and which plugins carry warnings. Inspect the result, as in this Python SDK example:

```python
import anthropic

client = anthropic.Anthropic()

with open("marketplace.zip", "rb") as archive:
    report = client.organization.plugin_marketplaces.validate_archive(archive=archive)

if not report.valid:
    raise SystemExit("marketplace content is not valid")
```